Updating multiple tasks, or creating multiple subtasks, can take an AI agent just one call in a tracker that has batch operations. A Jira-like project tracker in the Claude marketplace lists this among its key features and includes a tool named `task_batch_update`. That tracker is the plugin Saga — Project Tracker for AI Agents.